The Descript plugin for Claude, a video and podcast editor listed in the Claude marketplace, accepts three starting points: a file, a link, or the user's Descript drive. From there the user describes the result they want. The listing gives three examples of such requests: cleaning up a podcast episode, cutting an interview down to its best moments, and turning a webinar into short social clips for TikTok, Instagram, or YouTube.